Accion Labs appears at the Select tier in the Claude Marketplace's directory of service partners. It describes itself as an "AI-led Innovation Engineering company" that helps enterprises build, modernize and operate software and digital platforms. To do this, Accion Labs says it combines AI, data, cloud, automation and digital engineering.